A university library already runs an MCP server that exposes its catalogue tools, and a developer wants a Java reference-desk chatbot to let Claude use them. The first draft registers the server on the request and stops there, which is only half of the setup.

The MCP connector on the Claude API is a beta feature. In the Java SDK it is called through `client.beta().messages()`, using the `MessageCreateParams` from `com.anthropic.models.beta.messages`. A request needs two builder calls together:

```java
.addMcpServer(...)
.addTool(BetaMcpToolset.builder().mcpServerName(...).build())
```

The first call adds the server to the request. The second adds a `BetaMcpToolset` as a tool and identifies the server through `mcpServerName`. Both `BetaMcpToolset` and `BetaRequestMcpServerUrlDefinition` are imported from the same beta package, `com.anthropic.models.beta.messages`.